The maker of a running log for iPhone gets two recurring requests. Runners want up-to-date information about races, and they want their months of pace numbers analyzed. Summarizing stored text does not answer either one.

Claude, called through Apple's Foundation Models framework, has two abilities that apply. According to Anthropic's June 8, 2026 announcement, Claude can search the web for current information and can execute code for data analysis. The framework is Apple's way of using models natively from Swift, and Anthropic's Swift package lets it call Claude. The race question maps to web search, and the pace question maps to code execution. To wire this up, the developer adds the package, signs in with an Anthropic API key and makes a Claude request. The package handles tool calls and streaming back into the app's SwiftUI view.